**Which Claude organizations start with skill sharing turned on**

A Claude Team organization begins with the sharing of skills between colleagues switched on, and so does an Enterprise organization that has never set a skills preference. An organization with HIPAA readiness or another regulated configuration starts the other way, with sharing switched off. The control that holds this default is the Skill sharing toggle. Skills themselves are add-ons that give Claude specialized knowledge and workflows.